**Case review by** is the item to check when verifying an Enterprise Frontier Safeguards (EFS) workspace in the Claude Console. It appears in the workspace's side panel on the Workspaces page. For a company offering EFS to its customers, it should read either **My organization** or **My organization (approved user profiles only)** after the workspace has been created.